One connector call per distinct code is the validation cost in Anthropic's clinical-note-extract skill, however many times that code occurs. Scaling past the orchestrator-context ceiling of the workflow path is handled without loosening security: files are read by trusted code that a model does not steer, and each note gets its own process with tools disabled, matching the no-tools worker. The component doing this in the experimental Claude for Healthcare plugin is the runner `scripts/batch.ts`.